# Questions and answers: when does a Claude session limit stop applying?

Shortened session length is the setting, available on Enterprise plans and to Console Admins, that gives an organization's Claude sessions a maximum length. The questions here concern its edges.

**What governs a session when no limit is set?**
The default does. With the setting off, a session remains active for as long as the user stays active.

**How is the limit switched off?**
An admin with access to the setting selects "Disable" next to Shortened session length.

**Does disabling it rescue sessions that are about to expire?**
No. A session that is active when the setting is disabled keeps its scheduled expiration time. The return to activity-based behavior applies to new sessions, so users may be signed out one more time after the change.

**A user belongs to two organizations with different limits. Which one counts?**
The shorter one. If Organization A has a 7-day limit and Organization B has a 28-day limit, a member of both sees sessions expire after seven days.

**Why can't each organization's limit apply separately?**
A user has a single session that spans all of their organizations, not one session per organization. That one session is held to the most restrictive setting. For an admin of Organization B, this means a 28-day setting does not guarantee 28-day sessions for members who also belong to an organization with a shorter duration.